"Isabel Vasquez" and "Isabel R. Vasquez" count as the same name when Claude checks a list of households returned by CAISey, CAIS's assistant, because a middle initial is ignored in the comparison. Five other differences are ignored as well: case, spacing, punctuation, a leading "the" and the word "household". Claude applies this comparison to locate the household it was handed in CAISey's list, following `ask-caisey.md` in the Claude for Financial Advisors plugin from Anthropic.